**Removing the coding interface for a sales team**

Account managers at a furniture wholesaler use Claude Desktop on third-party (3P) to draft proposals. Several have clicked into a programming workspace by accident and called the help desk, confused. The desktop administrator wants it gone from their laptops without disturbing their daily use of Claude.

That workspace is Code, the embedded Claude Code interface, and it is on by default. To turn it off, the administrator sets `isClaudeCodeForDesktopEnabled` to `false` in the Claude Desktop on 3P configuration deployed to the sales laptops:

```json
{
  "isClaudeCodeForDesktopEnabled": false
}
```

Users on those devices can no longer open Code, and the Claude tab is unaffected. The change doesn't delete any Code sessions or conversations already on the devices. Engineers can keep Code if the key is left out of the configuration deployed to their machines.